**Comparing processor payouts with recorded deposits**

To show whether settlements from PayPal, Shopify, Square or Stripe agree with the books, Anthropic's small-business plugin lines up the two records next to each other. From the ledger come the deposit date and deposit amount. From the processor side come its name, the arrival date and the net payout. Subtracting the processor figure from the ledger figure gives the Delta column, and a Status column closes each row. The month-end-prep skill calls this the Reconciliation sheet, part of its close packet xlsx workbook.